A grants officer at a federal agency opens her old bookmark for Claude in the browser and finds she can't get in. She had months of drafting conversations there and assumes they are gone.

The bookmark pointed to Claude for Government Web, the web app, which is retired. Users can no longer open it. Her work has a way forward, though: users can still run the Claude for Government Web import, which copies their own conversations and projects into Claude Desktop. She installs or receives Claude Desktop connected to Claude for Government, chooses **Sign in with your organization**, makes sure the app is up to date, and runs the import herself. From then on she works in the desktop app instead of the browser.